# Design note: previewing non-text files that Claude reads

**Context.** Our viewer shows each file that Claude opens through the `Read` tool in the Claude Agent SDK for Python. Read has no single output shape, so the viewer selects a renderer from the top-level `type` key: `"text"`, `"image"`, `"notebook"`, `"pdf"`, `"parts"`, or, before Claude Code v2.1.317, `"file_unchanged"`. This note covers the four non-text formats.

**Images.** The `file` object carries `base64` data, `originalSize` in bytes, and its own `type`, which is the MIME type: `image/jpeg`, `image/png`, `image/gif` or `image/webp`. The inner and outer `type` keys must not be confused. An optional `dimensions` object supplies sizing for coordinate mapping, with `originalWidth` and `originalHeight` in pixels and `displayWidth` and `displayHeight` after resizing. Each of the four is optional as well.

```python
def width_scale(output):
    dims = output["file"].get("dimensions") or {}
    if dims.get("originalWidth") and dims.get("displayWidth"):
        return dims["originalWidth"] / dims["displayWidth"]
    return None
```

**Notebooks.** The renderer lists `file.cells` under the name in `file.filePath`.

**PDFs, form one.** With type `"pdf"`, the document arrives encoded in `file.base64`, alongside `filePath` and `originalSize` (bytes).

**PDFs, form two.** With type `"parts"`, pages were extracted as images. The `file` object holds `filePath`, `originalSize`, `count` (the number of extracted pages) and `outputDir` (the extraction directory). The optional `firstPage` sits beside `file` and gives the document page number of the first extracted page.

**Decision.** For `"parts"`, the viewer reads the page images from the `ToolResultBlock` content. It displays `count` as a caption and adds `firstPage` when that key has a value.